**Which calls can omit `anthropic-beta`**

An application built on Claude Managed Agents does not need a beta opt-in on every request it makes. Calls for agents, environments, sessions, vaults and deployments carry `anthropic-beta: managed-agents-2026-04-01`, while calls that work with files or skills can leave that header off entirely. The reason is release status: two APIs have left beta, namely the Files API and the Skills API.